Access to a user's claude.ai plugins became part of what Claude Code asks for when that user signs in. The request is made during sign-in with a Claude account, alongside the access that was requested before. Anthropic's changelog records this as a change in Claude Code version 2.1.273.